**Verdict traffic didn't resume after the feature was switched back on**

If an AI security server gets no verdict requests after Claude Enterprise Inference hooks are re-enabled, check **Enforce verdicts**: it needs to be turned on again by hand, and inspection stays stopped until then. The reset comes from the control that unlocks the **Data and privacy / Inference hooks** settings page, which sets enforcement to off on every activation. That control is **Allow for your organization**, in the **Inference hooks** section of **Organization settings** > **Data and privacy** in claude.ai.